TikTok, Instagram, YouTube, Reddit and Threads are the five platforms covered when a user wants to search organic, meaning unpaid, posts that are already working in a market. The Claude marketplace plugin that lists this search among its features is Hermoso Ad Research, which is read-only and requires a Hermoso account that is free to start.